**Q: Our company is on a Claude Team plan, so I assume we already have Claude Duet and just need to switch it on. Right?**

No. Team and Enterprise plans are not included in Claude Duet yet. Anthropic's proactive agent is a research preview, and access runs through a waitlist that is for Claude Pro and Max subscribers in the US. Three conditions therefore apply together: the plan has to be Pro or Max, the subscriber has to be in the US, and access goes through the waitlist. A Team or Enterprise plan does not qualify for now.